The scope pair `billing:attribution offline_access` gives a customer their own OAuth tokens in Linked billing. Linked billing is a beta feature of Claude Platform OAuth in which customers pay for your product's Claude usage through their own Claude organization. A customer whose only approved scope is the deprecated `org:billing_attribution` gets these tokens by approving your app again with that pair. Two things must be in place first. The app needs `billing:attribution` and **Offline access** turned on in the Claude Console, and it needs a default workspace.